Finding unused seats or comparing teams in a Claude Enterprise plan organization takes one typed question. Examples include "Which seats haven't been used in 30 days?", "Who are our top spenders?", "How many pending invites do we have?", "Show me spend by group," and "Which teams doubled their Claude usage this month?" Seat utilization rate, least active users, and value per seat are also covered. These questions go to analytics chat, where lists of individual users are capped at 20 people at a time.